`ACTIONS_ID_TOKEN_REQUEST_TOKEN` is the bearer credential a GitHub Actions step presents when asking GitHub for its OIDC token, the JWT that Workload Identity Federation (WIF) later exchanges for a Claude API access token. The request goes to `ACTIONS_ID_TOKEN_REQUEST_URL` with the audience `https://api.anthropic.com` appended. `jq -r .value` extracts the token from the response, and the shell writes it to the file the Anthropic SDK will read.

```bash
curl -sS -H "Authorization: Bearer $ACTIONS_ID_TOKEN_REQUEST_TOKEN" \
  "$ACTIONS_ID_TOKEN_REQUEST_URL&audience=https://api.anthropic.com" \
  | jq -r .value > "$ANTHROPIC_IDENTITY_TOKEN_FILE"
```